At month's end, an accounts payable clerk named Tomás gets an email from a packaging supplier that disputes an amount. To reply, he needs the supplier's record, the contract terms, the original order, the bill and any credit that was issued. His company keeps these in Zip, its procurement platform.

The Zip plugin from the Claude Marketplace can look up five kinds of record that match his list: vendors, agreements, purchase orders, invoices and credit memos. Once Claude is connected to his Zip account, Tomás can ask in plain language, for example, "Find the agreement and the invoices for this vendor," and then ask about the purchase order and any credit memo. The lookups use his own data and run under his own Zip permissions.